Hold mode is the default mode of Claude Code voice dictation and works as push-to-talk. Hold `Space` to record, then release it to stop and finalize the text. Claude Code recognizes a held key by watching for rapid key-repeat events from the terminal, so a brief warmup precedes recording. The footer reads `keep holding…` during warmup and `listening…` once recording is active. The first couple of repeated characters typed during warmup are removed automatically when recording activates. A single `Space` tap still types a space.